While drawing up a backup plan, an engineer on a bike-rental booking assistant opens the Claude Console hoping to find the company's encryption key there and save a spare copy. The Console is the wrong place to look.

With customer-managed encryption keys (CMEK), the key lives in the company's own key management service (KMS). Claude keeps only a record that points to that key, and Anthropic holds no copy of it.

Because there are two objects, there are two separate delete actions. **Delete encryption key** in the Claude Console removes the record, and is possible only while no workspace, including an archived one, uses the key. Deleting the key in the KMS is a different action, after which Anthropic can't recover the data the key protects. The engineer's plan should therefore list the key and the record separately.